A museum's web developer, Tomás, inherited an AI helper that was built for an exhibition now closing. He first needs to look at how it is configured, then change it for the last week, and finally put it away once the show ends.

In the beta Claude Managed Agents API for Amazon Bedrock, each of these steps targets one agent through its ID, written as `{agent_id}` in the path:

```
GET  /anthropic/v1/agents/{agent_id}
POST /anthropic/v1/agents/{agent_id}
POST /anthropic/v1/agents/{agent_id}/archive
```

The `GET` retrieves the agent. The update uses `POST` on that same path. Archiving is also a `POST`, sent to the path with `/archive` appended. Tomás substitutes the exhibition helper's ID into all three and runs them in that order as the week goes on.